**What counts as a "model safety issue" in Claude? I'm new to this and don't want to file the wrong thing on HackerOne.**

Anthropic names three kinds of issue for its Model Safety Disclosure Program on HackerOne: jailbreaks, prompt injections and harmful outputs. One example of a harmful output is content from Claude that could meaningfully assist cyber, biological or chemical threats.

Those three are included among model safety issues, and the program policy is where scope is set out, so check the policy before you submit if your finding doesn't clearly match one of them. A security vulnerability is a different category. For that, Anthropic directs researchers to its Responsible Disclosure Policy.